**Q: Our team keeps putting off evals because we can't design a perfect test case yet. A friend says rough evals from day one are still worth it. Is she right?**

She is, by Outtake's account. Jack Hayford, engineering lead for Outtake's agent platform, said in Anthropic's July 22, 2026 article that he thinks some engineers feel apprehensive about evals because they picture having to build a perfect case. His view is that building some version of evals from the very beginning makes you build the agent faster, regardless of how official or "perfect" those evals are. Outtake followed that path with the Recon Agent, its long-running cyber investigator on Claude: the team integrated agent evals from the start and arrived at a strong suite that runs many scenarios at once.